**I've been chatting with Claude about my projects for months. If I give Claude Cowork a task, does that history help, and does anything flow back the other way?**

It helps, and the flow runs in both directions. According to Anthropic's August 25, 2026 announcement, when Claude Cowork runs a task in the cloud, whatever Claude remembers from your chats is available to it. Context accumulated over months, such as your Q3 priorities and where your projects stand, is present as soon as you assign the task. Things that come up during Cowork work are then carried back into chat. Anthropic says the result is "less re-explaining and more picking up where you left off."